**Glossary: trust material and the setup component in the Claude Enterprise MCP tunnel stack**

**Setup component.** The part of the MCP tunnel stack that stores the install's certificates in a Secret. When Argo CD manages the stack, every full sync starts it again unless one of the two conditions below turns it off.

**`setup.skip`.** A chart value. While it is `true`, a full Argo CD sync doesn't run the setup component.

**Your own server certificate.** Using one is the other condition under which a full Argo CD sync leaves the setup component out.

**Setup token.** One answer to the question of who creates the certificates. The component stops calling the API once it has completed a successful run, so the token isn't needed for the Argo CD syncs that follow.

**Your own CA.** Another answer to that question, in which your certificate authority stands behind the certificates. Repeat runs carry a risk here. The component is unable to compare your CA or your domain with what the tunnel expects. If the CA's Secret or `tunnel.domain` has changed, the next run can leave running pods holding a certificate that the tunnel doesn't trust.

**Forward proxy CA.** The CA of a forward proxy, which you add to tunnel stack images that you build and then pin by digest.

**`forward-proxy-ca.crt`.** The file that holds the forward proxy's CA certificate. A change of that CA is handled in two rounds. Ahead of the change, the file gets both the old and the new certificate, and you build, pin the digests, and apply. At no other time does it hold two CAs. Once the change is over, reduce the file to the new certificate and go through build, pin, and apply a second time.